Content added at turn 5 of a Claude API conversation leaves turns 1 through 4 cached, while a line like "current date: X" or "user name: Z" written into top-level `system` invalidates everything that renders after it. For that reason, changing values are delivered inside `messages`. Models and platforms that support it take a system-role message:

```json
{"role": "system", "content": "<dynamic context>"}
```

Elsewhere, the same information is sent as text in a user message. The prompt caching rule behind this is to keep the system prompt frozen.